Six months after a lab meeting, a principal investigator was asked how one figure in a draft paper had been produced. The postdoc who made it had moved on, and nobody could reconstruct the steps. He wants the next project to run in a tool that keeps that history.

Claude Science, from Anthropic, is an application for the digital steps of research. Those steps include literature review, experiment design, data analysis, figure generation and writeups. The application tracks the provenance of every artifact, meaning the record of where each output came from, so that results can be reproduced and defended. If his group carries out the analysis and generates its figures in Claude Science, each figure is an artifact with tracked provenance, which is what he needs when someone questions a result.